# Code review: a Python status handler for zero data retention customers

This function belongs to a platform's own scheduled job on Claude Platform. It takes a marked end customer's `programs.efs.status`, the earlier value, and how long the `data_retention_exemption` feature has been `inactive`. It returns the platform's internal action names. The mark is the eligibility mark that zero data retention (ZDR) shares with Enterprise Frontier Safeguards (EFS).

```python
def actions(status, previous_status, exemption_inactive_too_long):
    if status == "rejected":
        return ["stop_zdr"]
    if status == "active" and exemption_inactive_too_long:
        return ["stop_zdr", "remove_mark"]
    return []
```

**Comment 1: `rejected` does too little.** This status calls for stopping ZDR, removing the mark, and treating the customer as one without EFS. Their requests then carry the unmarked user profile's ID through the workspace without EFS. They must never go to a workspace with EFS on, since EFS applies to all requests there and our bucket holds that safety data.

**Comment 2: the `active` branch does too much.** If the feature stays `inactive` for more than a few minutes, ZDR stops and the mark stays. Removing the mark ends the customer's EFS approval.

**Comment 3: `previous_status` is unused.** A `pending` status that follows `active` also means stopping ZDR.

```python
def actions(status, previous_status, exemption_inactive_too_long):
    if status == "rejected":
        return ["stop_zdr", "remove_mark", "serve_without_efs"]
    if status == "active" and exemption_inactive_too_long:
        return ["stop_zdr"]
    if status == "pending" and previous_status == "active":
        return ["stop_zdr"]
    return []
```

**Comment 4: define `stop_zdr`.** It should move the customer's requests for models under our ZDR terms to 30-day retention.